**`webhook-timestamp` as replay protection**

`webhook-timestamp` records when Anthropic signed an Inference hooks request, as Unix seconds written in a decimal string. Inference hooks are for Claude Enterprise organizations only. The AI security server, which receives these requests and returns verdicts, compares the header with its own clock and rejects a gap above 5 minutes, whether the value lies ahead or behind. A value that is not an integer is rejected too. In Python:

```python
try:
    signed_at = int(timestamp)
except ValueError:
    return False
if abs(time.time() - signed_at) > 300:
    return False
```